**Methods on the `sessions().events()` handle (Claude Managed Agents, Rust SDK)**

The value that `client.beta().sessions().events()` gives back works in both directions for a Claude Managed Agents (beta) session. Its `.stream(&session.id)` method opens the event stream for reading. Its `.send(...)` method posts events and takes an `EventSendParams`, built from a session ID and a list of events. A single event is still wrapped in a list, as `[event]`.

```rust
use anthropic::types::beta::sessions::events::{BetaManagedAgentsEventParams, EventSendParams};

let events = client.beta().sessions().events();
let mut stream = events.stream(&session.id).await?;
let event = BetaManagedAgentsEventParams::user_message("Run the tests");
events.send(EventSendParams::builder().session_id(&session.id).events([event]).build()).await?;
```